# Briefing for Supervising Attorneys: Jurisdiction and the `deadlines` Skill

**Subject.** The `deadlines` skill, in the legal-clinic plugin of Anthropic's claude-for-legal repository, tracks deadlines for law school clinics.

**Why it matters.** By the skill's own account, nothing threatens a clinic's operations more than a missed deadline. Students juggle several cases part-time and are replaced each semester, so dates held only in memory are lost at handoff, during finals week or after an unexpected withdrawal.

**The jurisdiction assumption.** Deadline calculations and warning thresholds in the skill presume the jurisdiction named in the clinic's CLAUDE.md configuration file. Deadlines, tolling rules, computation-of-time rules and local court practices vary materially from one jurisdiction or court to another. Where a matter involves a different state, a particular court's local rules or a federal vs. state forum question, the skill tells students to confirm the deadline against the governing rule with their supervisor before relying on it.

**How date checks follow jurisdiction.** The skill compares entered dates with plausibility bands, meaning typical ranges per deadline type. They load from this path, with federal bands always added:

```
references/plausibility-bands/{state}.md
```

Here `{state}` is the clinic's two-letter code from CLAUDE.md. The shipped `CA.md` is fully populated, while `IL.md` is only a placeholder structure.

**If the state's file is absent.** The supervisor can copy `references/plausibility-bands/IL.md`, add one row per commonly seen deadline type (typical range, triggering-event handling, computation-of-time rule, short cite), save it under the state's code in the same folder and run `/legal-clinic:deadlines` again.

**Gaps within a file.** A deadline type with no known band, such as an unusual filing, gets no sanity check. The skill still writes the entry and states in its `warnings:` field that no plausibility band applies.